# How to recover when Claude Code's browser commands stop working in Chrome

Claude Code controls a browser through the Claude in Chrome extension, which you connect by starting a session with `claude --chrome`. When browser commands that worked earlier in the session stop having an effect, go through these steps in order.

**1. Look for a blocking dialog.** Switch to the Chrome window and check for a JavaScript dialog: an alert, a confirm or a prompt. Dismiss it yourself, then tell Claude to continue.

**2. Move to a fresh tab.** If no dialog was in the way, or dismissing it didn't help, ask Claude to create a new tab and try again:

```text
Open a new tab and retry the last step.
```

The same request resolves the error "No tab available", which appears when Claude tried to act before a tab was ready.

**3. Restart the extension.** Open `chrome://extensions`, disable Claude in Chrome, and enable it again.

## If the session was sitting idle

Timing points to a separate case. When the browser tools stop working after a period of inactivity in a long session, run `/chrome` at the Claude Code prompt and select "Reconnect extension". On versions before v2.1.290, that option didn't restart a failed connection, so update Claude Code if the tools stay away.

## If the task isn't a browser task

Some work can't be done in a browser at all. For that case, Claude Code's computer use feature controls native macOS apps, and it is the option to pick in place of the Chrome integration.